Ninety days is the review interval in the example AI use policy that Claude Academy provides for nonprofits. Two events bring the review forward: a change in how Anthropic handles data, or the connection of a new system holding client information. The same passage identifies who is responsible, listing the policy owner, the Primary Owner of the Claude account, and the approving executive director with a date. It is the sixth and last of the tutorial's policy decisions, called "Policy owner, Primary Owner, signer, review date."